`memory_store_id` is the single path parameter of the beta Archive a Memory Store endpoint for Claude Managed Agents on Amazon Bedrock. It is a string holding the ID of the memory store to archive, in the form `memstore_...`, for example `memstore_01Wf3kQ8tZxB2mVr7HcJ4aNd`. It fills the placeholder in `POST /anthropic/v1/memory_stores/{memory_store_id}/archive`. Because archiving can't be undone, the store that this ID identifies stays archived.